**`git.private_hostnames`: when do I need it?** One of our Git hostnames resolves to a private address, and we manage its DNS. Another also resolves privately, but a different party runs its DNS. We use self-hosted Claude Managed Agents.

Control of the DNS records decides it. For the host whose records you manage, list the hostname in `git.allowed_hostnames` and also in `git.private_hostnames`, without a port in the latter:

```yaml
git:
  allowed_hostnames:
    - git.example.com
  private_hostnames:
    - git.example.com
```

For the host whose records someone else controls, use its IP address in place of the name, both in `git.allowed_hostnames` and in the repository URLs. Apply the settings change once the file is edited.